A salesperson under deadline types "take this all the way to a quote" and hopes for a price today, although the surface finish on the part is still unclear.

The `rfq-to-quote` skill in the Claude for Manufacturing plugin tells Claude not to draft one yet. No customer-facing quote, meaning no price, lead time or terms, is drafted in the same pass as the questions it depends on, even after that exact request. The stated reason is that "A quote built on an open question prices a guess, and once it exists it gets sent." While any drafted question is unanswered, the first pass ends after step 5.

One route remains. The estimator may choose to quote with those questions as exclusions. That is the estimator's own call at Gate 2, the bid/no-bid confirmation, made after seeing the questions, and it is not a default.